**Q: Last time I looked, the C# Vertex client for Claude couldn't count tokens. Still true?**

That information is out of date. Version 1.1.0 of Anthropic.Vertex, the Vertex AI package of the Anthropic C# SDK, was released on 2026-12-18 and added support for token counting on the Vertex AI client. Token counting means finding out how many tokens (the units of text that a model processes) an input amounts to.

If your project references an earlier Anthropic.Vertex release, such as 1.0.6 from 2026-12-09 or 1.0.0 from 2026-10-21, it predates this feature. Update the package to 1.1.0 to get token counting on the Vertex AI client.